The competitive-brief skill in Anthropic's product-management plugin adds two conditional research paths to its web search. If a knowledge base tool is connected, Claude searches for existing competitive analysis documents, finds win/loss reports or sales battle cards, and pulls prior competitive research. If a chat tool is connected, Claude searches sales or product channels for competitive mentions and finds recent deal feedback involving competitors. The skill writes these tools as the placeholders `~~knowledge base` and `~~chat`.